**Q: What does a policy denial look like to the agent? Is it the same error each time?**

No. The test prompt in the anthropics/claude-quickstarts OpenShell demo runs five commands. Writes under `/workspace` and `/tmp` succeed, and the other three fail in different ways.

`echo hi > /etc/hi.txt` returns `Permission denied`, because the policy lists `/etc` under `read_only`.

`curl -sS https://example.com` returns `curl: (7) Failed to connect to example.com port 443`. No rule names that host, so `connect()` fails at once.

`curl -sS https://api.anthropic.com/v1/models` reaches an allowed host, but the route is not one of the six permitted, so NVIDIA OpenShell answers with its own HTTP 403:

```
{"binary":"/usr/bin/curl","detail":"GET /v1/models not permitted by policy","error":"policy_denied",...}
```